If a credential was pasted into a system prompt by mistake, the Claude conversations using that prompt have been resending it on every turn. The usual advice to leave a live conversation's `system` and `tools` untouched stops applying here. Take the credential out of both fields in live conversations, then delete all of their `thinking` and `redacted_thinking` blocks, any of which might echo it. Injected text and personal data that has to be erased get identical treatment. The earlier reasoning is lost, and that loss is accepted: deletion outranks preserved thinking.